When a Claude Code plugin needs to talk to a serverless function, a microservice, an internal service or a REST API backend, the Model Context Protocol (MCP) server type listed for the job is HTTP. The plugin-dev toolkit's server types reference, which makes that match, also says how to run such a connection: every connection over HTTPS, tokens kept in environment variables, retries for transient failures, handling for rate limiting, and timeouts set to appropriate values.